The Email Design & Copy - Automations.app plugin in the Claude marketplace includes seven skills. Three of them design new emails: `design-email`, `design-lifecycle-email` and `design-promo-email`. The `edit-email-html` skill revises or converts HTML, `qa-email-html` reviews it, `write-email-copy` handles the text, and `prepare-poptin-campaign` builds a Poptin Campaign import package once the user opts in.